**Q: Do I have to run an MCP client to let Claude use an MCP server's tools?**

Not for remote servers. The MCP connector on Claude Platform connects Claude to remote MCP servers so that it can call their tools, and you run no MCP client of your own.

There are cases where you would still run your own client, for example to work with local servers, MCP prompts or MCP resources. For those, the SDKs include client-side MCP helpers, which convert between MCP types and Claude API types. In short, choose the connector for tools on a remote server, and use the helpers for type conversion when the client is yours.